Two ports change behavior when the server Helm chart upgrade enables the egress gateway proxy for self-hosted Claude Managed Agents on Kubernetes. API port 8400 opens to all sources, and your own restriction there is defeated, since a connection passes if any single network policy admits it. Metrics port 9464 is closed by the chart's new policy. To keep Prometheus scraping it, put Prometheus's namespace in `server.telemetry.prometheus.scraper.namespace` in `cma-server-values.yaml`.